Cite-then-fetch is a Claude Platform pattern that pairs the web search tool with the web fetch tool so that pages are not all fetched upfront. Claude runs a search, reads the snippets, selects the two or three results that look relevant and retrieves only those in full. The `tools` array for the Claude API is:

```json
{
  "tools": [
    { "type": "web_search_20260209", "name": "web_search" },
    { "type": "web_fetch_20260209", "name": "web_fetch" }
  ]
}
```